Similarity search retrieval selects examples for a Claude classification prompt one query at a time. A vector database runs similarity searches over a dataset of examples and returns the ones most relevant to the ticket being classified. The technique suits highly variable support requests. Examples are the most effective way to improve classification performance, but when requests differ widely, it can be hard to include enough of them in a single prompt.